**`Ctrl+Enter` and PostToolUse hooks in Claude Code**

`Ctrl+Enter` can end the turn in Claude Code while a tool is still running. If that happens and the tool finishes, the `PostToolUse` hooks, which are user-defined handlers that fire after a tool completes, run on the result and get 10 seconds to finish. In some cases the key behaves like `Esc` for these hooks, which cancels them at once. Two examples are a `!` command queued ahead of your messages and a session with background tasks disabled, for instance through `CLAUDE_CODE_DISABLE_BACKGROUND_TASKS`.